Time to first visible output, the delay until Claude's first text or tool call appears after any thinking, is the default wait in the `/claude-api latency-optimize` workflow for two kinds of application: a chat that streams and a voice turn. Voice narrows the definition. There the clock stops at the first text only, because a tool call isn't speech.